**Q: With several tool calls in one Claude Fable 5.1 response, how do the answers get paired with the right calls, including ones I can't satisfy?**

By ID. Every `tool_use` block gets its own `tool_result` block whose `tool_use_id` is that block's `id`, and all results travel in one user message. An unfulfillable call, such as reading a missing file, gets error text in `content` plus `"is_error": True`. In Python, with `FILES` mapping paths to contents:

```python
tool_results = []
for block in response.content:
    if block.type == "tool_use":
        path = block.input.get("path")
        if path in FILES:
            tool_results.append({"type": "tool_result", "tool_use_id": block.id,
                                 "content": FILES[path]})
        else:
            tool_results.append({"type": "tool_result", "tool_use_id": block.id,
                                 "content": f"File not found: {path}", "is_error": True})
messages.append({"role": "user", "content": tool_results})
```